**Knowing a Zoom Team Chat app is ready for development**

Ten checks, two of them for chatbots only, tell a developer whether a Zoom Team Chat app is ready for coding. The chatbot-specific ones are Team Chat enabled in the Surface tab and Team Chat Subscription configured. Every app needs the General App (OAuth) type rather than Server-to-Server, a suitable App Management Type, an OAuth redirect URL, entries in the OAuth allow lists, the required scopes, the required credentials, a `.env` file holding those credentials, and a successful add to the account. Together they form the verification checklist in the Zoom plugin's team-chat setup guide.